**Comparing the two routes to Claude**

*A startup founder told me Claude can only be had directly from Anthropic. Then I saw it offered via cloud providers. Which is true, and what should decide it for us?*

Both routes exist. Claude is available through the first-party Claude API at `https://api.anthropic.com` and through cloud platforms. Four criteria guide the decision:

1. **Infrastructure:** what your systems already run on.
2. **Feature availability:** whether the route offers the features you plan to use.
3. **Compliance requirements:** any that apply to your organization.
4. **Pricing preferences:** how you prefer to pay.

The choice also determines how you authenticate. On a cloud platform you use that platform's own credentials, whereas the Claude API needs a Claude Console account and one of its authentication methods.